**Q: Hi all, I'm trying webhook events on an MCP server and got error `-32027` back. The URL looks fine to me. How do I find out what the server didn't like?**

Read `data.reason` on the error. In the MCP Events extension proposal (SEP-3415, created 2026-10-05), `-32027` is `CallbackEndpointError`. It is used in webhook mode only, where the server POSTs events to a callback URL, and it means that the callback endpoint you supplied failed verification or could not be reached.

`data.reason` is one of the `lastError` categories: `connection_refused`, `timeout`, `tls_error`, `http_4xx`, `http_5xx` or `challenge_failed`.

A `delivery.url` that is malformed or not `https` produces a different error, `InvalidParams` (`-32602`), so `-32027` points at the endpoint's verification or reachability.